A technical writer has a large amount of house-style material to give Claude. He worries that all of it will be read in on every request, including requests that have nothing to do with style.

Claude skills, which are folders of instructions built around a SKILL.md file, handle this through progressive disclosure. Anthropic's "Complete Guide to Building Skills for Claude" describes it as a three-level system. The YAML frontmatter is always loaded in Claude's system prompt. The SKILL.md body is loaded when Claude thinks the skill is relevant to the current task. Linked files, bundled within the skill directory, are ones that Claude can choose to navigate and discover only as needed. The guide says that this design minimizes token usage while maintaining specialized expertise. For the writer, only the frontmatter is present all the time.